**Q: What are the exact `type` and `name` strings for the text editor tool in a Messages API call? I keep mixing them up.**

The `type` is the dated version, `text_editor_20250728`, and the `name` is `str_replace_based_edit_tool`. Put both in one entry of the `tools` list. With the Anthropic Python SDK and `claude-opus-5-6`:

```python
client = anthropic.Anthropic()

response = client.messages.create(
    model="claude-opus-5-6",
    max_tokens=1024,
    tools=[{"type": "text_editor_20250728", "name": "str_replace_based_edit_tool"}],
    messages=[
        {
            "role": "user",
            "content": "There's a syntax error in my primes.py file. Can you help me fix it?",
        }
    ],
)
```

Those two fields are enough to enable it, since Anthropic defines the tool's schema. A prompt like this one gives Claude a reason to look at or change a file, and the tool calls it makes are yours to run.